**Decision Guide: Is Akil — New York City a Fit for City Government Research?**

Akil — New York City is a Claude marketplace listing for exploring NYC public records. The questions below help someone who studies city money or city agencies decide whether to connect it.

**Is your topic public spending?** Akil has tools in this area. Capital work and borough funding are represented by `akil_capital_projects` and `akil_borough_president_funding`, and budget tools include `akil_budget_proposal`, `akil_budget_changes`, `akil_budget_comparison`, and `akil_budget_measures`.

**Are you examining agencies, oversight, or campaigns?** Relevant tools include `akil_agency_staffing`, `akil_agency_rules`, `akil_audit_history`, `akil_311_complaints`, and `akil_bp_ulurp_recommendations`. Campaign tools include `akil_campaign_finance` and `akil_campaign_bundlers`.

**Is cost a concern?** The connection is free, and Akil asks for neither a credit card nor a paid plan. That covers Akil's side only, because Claude may set its own plan or workspace requirements.

**Do you lack an Akil account?** That is no obstacle. Sign-in works through Google or through a code sent by email, and Akil sets up a free account for new users during that sign-in.

**Do you need another city's records, the ability to edit records, or an official ruling?** Akil is a poor match in these cases. Its coverage centers on New York City, its access is read-only, and it makes no official agency determinations.